Jun's new Python agent runs on his laptop, where it points at a folder he cloned, but his teammate's build has no such folder. He needs dependencies that resolve the same way everywhere.

In the project's virtualenv, running this from the root of the `anthropics/commerce-agents` repository installs its seven packages and their pinned dependencies:

```
pip install -r requirements.txt
```

For the project's own `requirements.txt`, the commerce-builder plugin's `/scaffold-commerce-agent` command allows two choices. One pins the packages at the recorded ref, the tag or commit noted during planning, with one line each for `commerce-common` and the role's `core` and runtime directories:

```
git+https://github.com/anthropics/commerce-agents@<ref>#subdirectory=<PACKAGE_DIR>
```

The other vendors the packages into the project. An editable path is never used, so Jun replaces his link to the local clone with one of these two forms.